A travel search company deploys its MCP tunnel stack for Claude Enterprise through Argo CD. During a compromise response, the engineer turned off automated sync and stopped the stack. With a replacement tunnel created by the Owner, the question is whether the Application needs a new name.

It can keep the name, which is safe to reuse because its stack is stopped. Before installing, proceed in this order:

1. In the Application, change `tunnel.id` and `tunnel.domain`, and set `tunnel.connectTokenSecret` to the new token's Secret.
2. Record the current `setup.skip` value.
3. Set `setup.skip: false`.
4. After the first successful sync, restore the recorded value and automated sync.

The Helm values aren't reused if the old tunnel's banner said "This is a beta tunnel." An Application that you don't reuse is deleted, since automated sync brings the Deployment back.